**A location-only check for helper scripts in Claude Code on Windows**

On Windows, file location is the only thing that Claude Code in the terminal examines before running the **Helper script** or **OTLP headers helper script** from the Enterprise Admin Console. For that reason, administrators should leave the install folder's default permissions unchanged. Each file, whether the script or something named in its arguments, is specified by full path. The `(x86)` folder, `C:\Program Files (x86)`, is the wrong place. The script and those files belong under `C:\Program Files`.